Claude Tag, which adds Claude to a Slack channel, was built by Anthropic to speak up only when it is useful. Anthropic stated the view behind this in its August 13, 2026 announcement: "An annoying agent is worse than an unhelpful one." In most channels, on most messages, the result is that Claude says nothing.